**What central skill provisioning offers, according to Anthropic**

Central skill provisioning lets admins on Claude Team and Enterprise plans deploy skills, which are repeatable workflows taught to Claude, across their organization. Anthropic says the arrangement "gives organizations consistent, approved workflows across teams while letting individual users customize their experience." Provisioned skills start out enabled for all users, and each user may switch individual ones off. The claim appeared in Anthropic's announcement of December 18, 2025.